# Access review: moving a Claude Console Admin to a narrower role

**Change requested:** Dana is leaving an operations position for a coding job on another team. The request moves her organization role in the Claude Console from Admin to Claude Code User.

**Reviewer comments**

*The new role fits the job.* Claude Code User gives Dana the playground, Claude Code, and access to the organization's Claude Code workspace. She can still view MCP (Model Context Protocol) tunnels.

*List the duties that she is giving up.* As an Admin, Dana could take any action open to the User, Developer, and Billing roles, and she managed users and their role assignments. She could also send events to active (non-archived) sessions and create MCP tunnels. Name the Admin who will cover these tasks before the change goes through.

*Account for Workspaces.* Dana's Workspace Admin permissions in all Workspaces came automatically from being an organization Admin. If she should administer one particular Workspace in her new job, plan a Workspace role for it, because Workspace roles can add permissions on top of the organization-level baseline.

*The billing email is missing from the request.* Dana's address is the organization's primary billing email. Removing an Admin role, like removing a Billing role, does not automatically update that address in Anthropic's payment processor. Someone has to contact Anthropic's Support Team (https://support.claude.com/en/articles/9015913-how-to-get-support) to modify the primary billing email. The Support Team also handles adding further billing contact emails, so the finance manager's address can go in the same message.

**Verdict:** Approve once a covering Admin is named and the Support Team has been contacted.